**Q: So I deployed the Modal demo from claude-quickstarts, and the runner output says `failed to download skill`. The session kept going anyway. What's going on?**

That message is the expected result of the demo's default setup. The skills API accepts only the environment key, and the claude-quickstarts Modal demo keeps that key in the webhook function, out of the Sandbox, because the agent runs arbitrary bash and could read it there. The Sandbox holds only a per-session secret, which the skills API does not accept. As a result, the agent's skills are not downloaded by default: `sandbox_runner.py` logs `failed to download skill` and carries on with the session.